**Q: Which tools come with Jam's MCP? Exact names, please.**

Jam's listing in the Claude Marketplace shows six tools for Jam's MCP, which connects Jam screen recordings to developer tools:

- `getDetails`
- `getConsoleLogs`
- `getNetworkRequests`
- `getScreenshot`
- `getUserEvents`
- `analyzeVideo`

Five of the six names begin with `get`, and `analyzeVideo` is the exception. All six are written in camel case, with a lowercase first letter and a capital at the start of each later word. Note that `getScreenshot` is singular, while `getConsoleLogs`, `getNetworkRequests` and `getUserEvents` are plural. The Jam listing is at claude.com/marketplace/plugins/jam.